Transcripts in an Enterprise Frontier Safeguards (EFS) Amazon S3 bucket on Claude Platform expire after 28 days by default, and 28 is also the highest setting allowed, with 1 the lowest and no fractions. Review summaries share that lifetime unless the review file lifetime, `review_expiry_days`, is smaller. Expired transcripts and summaries linger as noncurrent versions for no more than 3 further days. A different number is appropriate only when Anthropic gives you one. The Terraform variable controlling this is `transcripts_expiry_days`.